**Is a tool call safe to run once `content_block_stop` arrives?**

My agent loop on the beta Claude Messages API parses the tool input and executes it as soon as it sees `content_block_stop`. I've always treated that event as proof that the block is finished.

**Answer:** Check the event's optional `incomplete` boolean first. It is `true` when the block is left out of `content` because the response stopped, or a fallback model took over, before the block was complete. It is `false` when the block is in `content`.

```json
{"type": "content_block_stop", "index": 1, "incomplete": true}
```

Do not run an incomplete `tool_use` block. Do not parse the input of an incomplete `tool_use`, `server_tool_use` or `mcp_tool_use` block either. When a `fallback` block follows the incomplete one, it has the same `index`.